**Briefing memo: what Anthropic has published about Claude Sonnet 5.6**

To: Marcus, who is preparing Thursday's lunch talk

You asked for primary material on Claude Sonnet 5.6 (`claude-sonnet-5-6`), which Anthropic released on December 21, 2026. Three documents are worth citing, and two of them have names that are easy to mix up.

The *system card* concerns safety. Anthropic uses it to record the safety evaluations of Claude Sonnet 5.6 and the deployment decisions for the model. Find it at https://www.anthropic.com/document/claude-opus-5-6-sonnet-5-6-system-card. Cite it if the audience asks what testing and release judgments stand behind the model.

The *system prompt* is a different thing: a set of instructions given to a model ahead of a conversation. Claude Sonnet 5.6 uses one on claude.ai and in the Claude apps, and Anthropic publishes it among its system prompts release notes, at https://platform.claude.com/docs/en/release-notes/system-prompts/claude-sonnet-5-6. If your demo runs on claude.ai, this is the text to show when people wonder what the model was told before you started typing. Label the slide with that scope, since the published prompt is the one for claude.ai and the Claude apps.

The *announcement* is the launch post on anthropic.com, located at https://www.anthropic.com/claude-opus-5-6-and-sonnet-5-6. It suits your opening slide, where you introduce the release.

For the closing slide on planning, Claude Sonnet 5.6 has the status "Active (latest)", and its retirement will come no sooner than December 21, 2027.